**Reviewing a `/design` canvas**

A canvas from Claude Code's `/design` command (v2.1.265 or later) is published to claude.ai as a Claude Design artifact holding the drafted design as artboards. Open it in a desktop browser to review them. You can select an element on an artboard and change it, and your edits save automatically. Each artboard can be exported as PNG or PDF. On Team and Enterprise plans, the Design template must be turned on for the organization.